`client.beta().organization().users()` gives Rust programs beta access to an organization's users through the Anthropic Rust SDK. `retrieve(UserRetrieveParams)` sends a GET and `update(UserUpdateParams)` sends a POST to `/v1/organizations/users/{user_id}`, and each returns `BetaOrganizationUser`. `list(UserListParams)` calls `GET /v1/organizations/users` and returns `Page<BetaOrganizationUser>`. The users resource has no `create` method.

```rust
// params is a UserListParams; returns Page<BetaOrganizationUser>
client.beta().organization().users().list(params).await
```